**Why a plugin's hooks, MCP servers, and CLIs show no description**

In Claude Enterprise Plugins API responses, hook, MCP server, and CLI entries never carry a description; the value is `null` every time. They are identified by `name` alone: the triggering event for a hook, the manifest key for an MCP server, the executable's name for a CLI. These entries sit beside skills, commands, and agents as `{"type", "name", "description"}` objects, grouped as `skill`, `mcp_server`, `command`, `agent`, `hook`, then `cli`, and ordered by name within a group. The list covers the served version and is called `components`, which reads `null` if it was not recorded.